The Affinity MCP server, which connects Claude to the Affinity by Canva desktop app, provides eleven tools according to its Claude marketplace listing. In the order listed, they are `execute_script`, `render_spread`, `render_selection`, `list_sdk_documentation`, `read_sdk_documentation_topic`, `search_sdk_hints`, `list_library_scripts`, `read_library_script`, `save_script_to_library`, `add_sdk_hint` and `report_sdk_issue`. The server runs locally on the user's device and is only active when both Claude desktop and Affinity are running.